**Tying an end customer's Bedrock project to their identity at Anthropic**

An Organization Admin's credential is required to connect an Amazon Bedrock project with the user profile that identifies an end customer under Enterprise Frontier Safeguards (EFS). The platform puts the profile's ID in the path, sends the unaltered project ARN as `workspace_arn` and the project's token as `application_token`, and adds the beta header `anthropic-beta: user-profiles-bedrock-workspaces-2026-10-21`. A `bewo_` prefix on the response's ID marks a successful link. The endpoint that receives all this is `POST /v1/user_profiles/{profile_id}/providers/aws/bedrock_workspaces`.